Anthropic has no embedding model of its own, so embeddings (numerical representations of text used to measure semantic similarity) come from a separate provider. The one that Anthropic's guidance for Claude Platform walks through is Voyage AI by MongoDB, which offers a wide variety of models and capabilities. Anthropic still advises assessing a range of embeddings vendors to find the best fit for your specific use case.